Scanned tide and weather charts feed a planning app for a sailing club, and Claude Opus 5 reads values off them. When small labels came back wrong, the developer's first fix was to let the model think longer about each image, which raised the cost.

Giving the model tools is the better move. The vision performance of Claude Opus 5 is strongest when it has tools to iteratively analyze, crop and visually verify its work. With a cropping tool, the model can isolate the corner of the chart that holds the fine print, examine it, and check its reading against the image again.

Cost points the same way. For vision tasks on Claude Opus 5, tool use is a more cost-effective lever than thinking alone, so the developer should add analysis, crop and verification tools before paying for more thinking.